Authority on both sides of the link is needed to direct a Claude plan's included API credits to a Claude Console organization. The Console side calls for Admin or Billing. The plan side calls for an Owner or Primary Owner on Team, and for the subscriber on Max or Ultra. If no organization exists yet, the claim flow can create it, or it can be set up first at platform.claude.com.